**Q: I figured Claude Tag would fetch one access token from our authorization server and share it across the whole workspace. Why do the logs show so many grants?**

The cache doesn't work at workspace level. With an authorization server connection, Claude exchanges an identity token for your access token, and Claude Tag caches that access token per channel. A token issued for one channel is never used for another, so each channel that calls your APIs triggers its own exchange.

Caching also doesn't limit a channel to one exchange: your server may still see more than one grant for the same channel within a token's lifetime. Caching happens at all only when `expires_in` is between 5 minutes and 1 day, inclusive.